One worker in an airline's internal tooling keeps getting 429s while reading security settings, and it retries instantly in a tight loop. Soon unrelated jobs calling Anthropic's Compliance API are throttled too, although the looping worker has received no data.

The worker is calling the Security posture endpoint, which has two gates. First is the shared limit of 600 requests per minute for the parent organization, across all its keys and all `/v1/compliance/*` endpoints. Second is the endpoint's own lower limit, also keyed to the parent organization. Any request the shared limit lets through is then counted against the endpoint's limit. When that second limit refuses it, one shared request has already been spent, which is how the loop drains everyone's budget.

The worker should wait the seconds given in `retry-after` before each retry. A different key under the same parent draws on the same two limits.